At a bicycle repair shop, one Claude API call diagnoses a fault and a second call prices the job. To give the second call a head start, the developer copies the diagnosis's reasoning block into the customer's message as background. The request comes back as a 400 `invalid_request_error`:

```text
messages.{i}.content: thinking blocks may only be in `assistant` messages
```

A thinking block is the part of a response that holds Claude's reasoning. The Claude API allows it only in a message whose role is `assistant`, and a `user` message can't contain one.

The repair is to put the block back in the assistant message that it came from. The conversation then holds the diagnosis as an assistant turn, sent exactly as it was returned, and the pricing question follows in a `user` message.